# Self-test: four situations on Claude Models on Google Cloud (Anthropic managed)

Work out each answer before reading it.

**Situation 1.** A colleague says that Google runs the API for Claude Models on Google Cloud (Anthropic managed), since the bill comes through Google Cloud. Is that right?

*Answer.* No. The offering is the Claude API, run by Anthropic and reached through your Google Cloud project. Google Cloud's part is access and billing.

**Situation 2.** An engineer runs this command, and `gcloud` can't find the second service:

```bash
gcloud services enable claude.googleapis.com \
  anthropic-managed-claude.cloudpartnerservices.goog \
  --project=my-project-id
```

Can the project go without it?

*Answer.* No. `anthropic-managed-claude.cloudpartnerservices.goog` is the Marketplace service that attributes the project's usage to the subscription, and each calling project enables it. The engineer should have the command run as the account that completed the Google Cloud Marketplace purchase, or contact the Anthropic account representative.

**Situation 3.** An administrator assumes that the contact email address entered during activation is used once and then forgotten. What is missing from that picture?

*Answer.* Anthropic uses the address for service notices as well as for setup notices. It also records the address with the acceptance of the Business Associate Agreement (BAA) if the organization enables HIPAA readiness.

**Situation 4.** A first API call succeeds, and thirty seconds later the Usage page in the Claude Console shows nothing. Was the call lost?

*Answer.* An empty page this soon doesn't show that. Usage data can take a few minutes to reach the Claude Console, so wait and look again.